# "My SDK has no `agent_token_header` field"

**Situation.** You are defining an agent on a self-hosted Claude Managed Agents server through a Claude SDK (Python, TypeScript, Go, Java, PHP or Ruby). You want the server to send an agent identity token, a short-lived JWT naming the agent, to an MCP server. The SDK's MCP server entry offers neither `auth` nor `agent_token_header`.

**Cause.** The SDK doesn't have these two fields.

**Fix.** There are three ways to get the field into the request:

1. Add it to the MCP server entry as an extra field.
2. If your SDK's page shows extra fields only at the top level of a request, make `mcp_servers` the extra field and pass the whole list.
3. Send the request as plain JSON.

**What to send.** For a receiver that wants only the token, the list looks like this:

```json
{
  "mcp_servers": [
    {
      "type": "url",
      "name": "tickets",
      "url": "https://mcp-gateway.example.com/tickets",
      "auth": {
        "type": "agent_token",
        "audience": "https://mcp-gateway.example.com"
      }
    }
  ]
}
```

The server then signs a new token for each tool listing or tool call and sends `Authorization: Bearer <token>` instead of a vault credential.

For a receiver that needs the vault credential too, swap `auth` for this field:

```json
"agent_token_header": {
  "audience": "https://mcp-gateway.example.com"
}
```

Now the `Authorization` header carries the vault credential, just as it does for an entry with neither field. The token moves to a header named `Agent-Identity-Token`, and its value has no `Bearer` prefix.